**Decision guide: does Claude Cowork fit the job in front of you?**

*Do you want to hand over an entire task?*
Claude Cowork is the product for that. It lets you pass complete tasks to Claude.

*Where does the work live?*
Check the job against the three things that Claude works with directly in Claude Cowork: files stored on your computer, your connected tools, and your browser. A job such as sorting out a folder of drafts falls under files on your computer, and a job that takes place on web pages falls under the browser.

*Do you want to see what Claude intends to do before your machine is changed?*
Claude Cowork allows for this. Once you have delegated a task, meaning that you have handed it off to Claude, you can look over Claude's plan for it. That review comes before Claude makes changes on your machine.

*Would you like to watch the process before trying it yourself?*
Claude Academy has a video tutorial called "Delegating your first task in Claude Cowork". It runs 4 minutes. It walks through setting up folder access and connectors, handing off a first task, and reviewing the plan ahead of any changes.

If your job is a whole task that involves your files, connected tools or browser, that video shows the basics you need to begin.